**Q: `claude mcp add --scope project` just stops. My `.mcp.json` has servers in it. Bug?**

Look at how the file is laid out. Claude Code 2.1.327, dated November 17, 2026, changed `claude mcp add --scope project` to stop when `.mcp.json` lists its MCP (Model Context Protocol) servers at the top level with no `mcpServers` key. Before that change, the command overwrote the file in this situation. The stop is deliberate and leaves your file as it was. Open `.mcp.json` and check whether the server names sit directly at the top level rather than under an `mcpServers` key, because that layout is what triggers the stop.